**Q: I assume that once I connect Claude to Sandstone, it can read everything in our legal department's workspace, even things my own account can't open. Is that how it works?**

No. Through the Sandstone connector, Claude sees only what you can already see in Sandstone, the system that holds a legal department's requests and related records. If a record is outside your own view, it is outside Claude's view as well. Within that limit, Sandstone's Claude marketplace listing names six kinds of things that Claude can look up: requests, tasks, documents, companies, people and teams. The listing adds that the connector is limited to the signed-in user's workspace and permissions.